**`TaskStarted`, `TaskProgress`, `TaskNotification` and `stop_reason`**

`TaskStarted`, `TaskProgress` and `TaskNotification` are message subclasses added in version 0.1.46 of the Claude Agent SDK for Python. They improved type safety for code that handles task-related events. `stop_reason` is a field that the same version placed on `ResultMessage`, and it allowed callers to inspect why a conversation turn ended.